A failed work item whose log mentions a missing sessions token points to one of two causes on a self-hosted Claude Managed Agents (beta) worker. Your organization may not have memory stores on self-hosted sandboxes enabled; support is the next step if a single process both polls and runs sessions and the message persists. Otherwise, the message `the work item carried no sessions token` (Go: `ErrSessionMemoryNoToken`) means your code dropped a value it should pass along: the work item's `secret` (C# and Go: `Secret`).